**Q: Who decides which ServiceNow tools show up for me in Claude?**

If your ServiceNow admin provisioned the ServiceNow connector for your organization, that admin's configuration determines it. The connector's Claude marketplace listing states the rule this way: "If your ServiceNow admin provisioned this connector for your organization, your available tools reflect their configuration." The statement is conditional on the admin having done the provisioning. In that case, the set of tools you see in Claude follows what the admin set up. Separately, the listing says the connector respects your existing ServiceNow permissions and security controls when it runs workflows and actions.